**Traditional SDLC and AI-native SDLC, compared stage by stage**

Anthropic's AI-native SDLC playbook, dated August 21, 2026, contrasts two ways of running the software development lifecycle (SDLC), the process that moves software from idea to production. In the traditional version, each of six stages is a separate phase belonging to a different role, from product managers through to operations, and work passes along by documents, tickets and sign-offs. The AI-native version pairs the old control objectives with new enforcement. It is a loop rather than a line, with AI embedded at each point and automated handover. The playbook presents these as ends of a spectrum, with most organizations somewhere in between.

- **Plan.** Committees traditionally gather requirements through workshops and sign-offs. In the AI-native version, Claude synthesizes pain points straight from the sources into intent.md, a file that is human readable and machine actionable.
- **Design.** Analysts used to write a spec for designers to parse. The playbook compresses requirements and design into one working session with an agent, guided by standards encoded as skills and versioned in git.
- **Build.** Handwritten tests and code give way to AI-generated ones, and institutional knowledge is kept in versioned, machine-readable CLAUDE.md files and skills.
- **Test.** QA gates at stage boundaries are replaced by continuous evals woven through implementation.
- **Deploy.** Instead of people reviewing every line, layers of agentic review do the work, and humans review regulated and critical code. Hooks act as approval gates, enforcing governance as the AI acts.
- **Maintain.** Agents rather than humans monitor live deployments, and any breached control band is diagnosed and written back into the loop as a new intent.md.